Similarweb is a plugin listed in the Claude marketplace on claude.com. Its listing sums up what it provides in one line: "Real time web, mobile app, and market data." The page carries an "Add to Claude" link, which opens in a new tab and is how a user adds the Similarweb plugin to Claude. The listing's address is claude.com/marketplace/plugins/similarweb.